**Letting in your GitHub Actions jobs and nobody else's**

Tokens for your GitHub Actions jobs come from the same issuer URL as tokens for every other GitHub Actions customer. A self-hosted Claude Managed Agents server therefore has to match on a claim whose values belong to your callers alone, and `repository_owner_id` is such a claim. Google also shares one issuer URL, and since its tokens contain no groups, the claim to use there is `sub`. Matching on `email` fails the test, because personal accounts can have company addresses. The issuer entry field that selects the claim for comparison with `roles` is `groups_claim`.